Seeing **Tunnels** in claude.ai's **Organization settings** does not always mean that a Claude Enterprise organization has been granted access to MCP (Model Context Protocol) tunnels. Open the tunnel's page and look for any of three signs: a **Beta** badge, **Beta token**, or a missing **Connect tokens** section. Any of them marks a research preview tunnel, and its organization has to request access from the Anthropic account team before an upgrade.